# Code review: a redaction hook for Code Mode

The change under review adds a Claude Code `PostToolUse` hook on `REPL`, the tool that runs the JavaScript Claude writes in the experimental Code Mode. The hook is meant to hide a deploy token and any images. This is the faulty output that the draft prints:

```json
{
  "hookSpecificOutput": {
    "hookEventName": "PostToolUse",
    "updatedToolOutput": {
      "result": "deploy token: REDACTED",
      "stdout": null
    }
  }
}
```

**Comment 1: broken shape.** The copy of `tool_response` must carry `code`, `stdout`, and `stderr` as strings, with `error` either a string or left out. The draft drops two of those fields and sets `stdout` to `null`, so Claude can receive the unredacted output.

**Comment 2: incomplete redaction.** Only `result` is rewritten. Cover `stdout`, `stderr`, and `error` too. Handle a missing or `null` `result`, and remember that `error` exists only when the code failed or was stopped.

**Comment 3: non-text output.** Set `images` to `[]`, and return the copy on every run. Hiding PDFs (`documents`) or `imagePagesFailed`, which lists the file path and error for each PDF page that couldn't be shown, works the same way. On v2.1.331 or later, keep `uncutOutputNote` out of the copy, since it hands Claude a path to the uncut text.

**Comment 4: blocking.** When the hook blocks, print the redacted copy in the same JSON as `"decision": "block"`. A block without the copy leaves the original output readable to Claude.

**Comment 5: errors.** A crash, a timeout, or invalid JSON gives Claude the original output. Catch errors and print placeholder text in the redacted fields.

Corrected value for `updatedToolOutput`:

```json
{
  "code": "(await $`cat notes.txt`.text())",
  "result": "deploy token: REDACTED",
  "stdout": "",
  "stderr": "",
  "toolsUsed": ["Bash"],
  "images": []
}
```